**Glossary of session-level usage terms in Claude Managed Agents**

**`session.usage`.** An event holding a snapshot of a session's cumulative usage, including its token totals. It is found in the events list (`GET /v1/sessions/{id}/events`) and in the session stream (`GET /v1/sessions/{id}/events/stream`). In a multiagent session, a child thread's own stream does not include it.

**`usage` (on the session object).** A field with the same totals as the event. It suits a client that fetches the session and is not following its events.

**`list_cost`.** The session's tracked list cost so far, given as an object with `amount` and `currency` and rounded to the nearest cent.

**`budget`.** An echo of the session's spending cap. The event includes it only when the session has a budget set, so a parser should treat it as optional.

**`active_seconds`.** The number on which runtime cost is priced. Overlap between concurrent threads is counted once: if two threads both run through the same 20 seconds, those 20 seconds add 20 to the session's figure and not 40.

**`server_tool_use`.** A group of two counts for server-side tools, `web_search_requests` and `web_fetch_requests`.

**`web_search_requests`.** The count of web search requests in the session.

**`web_fetch_requests`.** An informational count that is currently always 0, since web fetch is not metered. A zero in this field says nothing about whether the agent fetched pages during the session.